A final result closes an async tool call in the Claude Messages API. If a call was first answered with `status: "running"` and later ended with a final result such as `"completed"` or `"failed"`, a further `tool_result` for it isn't accepted. An example is a progress update sent after the completion was already reported. Removing that trailing result from the request is the remedy, and leaving it in returns the 400 error `was sent after the call ended`.